**Is there any knob in a Chat Completions request that asks Claude for adaptive thinking? Maybe `reasoning_effort`?**

No direct one exists in Claude's OpenAI SDK compatibility layer, the feature that lets OpenAI clients call the Claude API. `reasoning_effort` is ignored, and setting `thinking` to `{"type": "adaptive"}` returns a 400 error. Adaptive thinking does get used in one case. Some models reject the `enabled` thinking type in the native Claude API, and for those the layer turns `{"type": "enabled", "budget_tokens": N}` into adaptive thinking. On those models `budget_tokens` is still a required part of the object, yet the number you give changes nothing. On Claude 5 and later models and Claude Mythos Preview, omit `thinking` altogether, because it is already on.